**I'm new to DevExpress and want to build an accordion-style menu in a WinForms app. Does the Dx Winforms plugin for Claude have anything for that?**

Yes, the skill you want is devexpress-winforms-accordion. It is part of Dx Winforms, the plugin made by DevExpress and listed in the Claude marketplace, and it is described as an expert skill for the DevExpress WinForms AccordionControl. Creating and populating accordion menus is among the topics that it covers. Two names are worth knowing as a newcomer. The control's full type name is `DevExpress.XtraBars.Navigation.AccordionControl`, and the NuGet package that it comes in is `DevExpress.Win.Navigation`.